**The `requires data sharing` 403 error on Agent Platform**

A 403 error saying `requires data sharing` is how Google Cloud's Agent Platform (formerly Vertex AI) rejects Claude Code requests to Claude Opus 5.6 when the project isn't confirmed for zero data retention and data sharing is off. There are two fixes. If you need zero data retention, switch to Claude Opus 5.5 by completing the steps that confirm zero data retention for it. Otherwise, turn on data sharing for each location you use, from the Claude Opus 5.6 page linked at https://docs.cloud.google.com/gemini/platform/models/partner-models/claude. Shared prompts and responses go to Anthropic and are kept at least 30 days.